**Q: Rolling out an LLM gateway for Claude Code. Steps? Does it vary by vendor?**

The sequence is the same whichever gateway product you choose:

1. Deploy the gateway, following its own documentation, and give it your provider credential so it can authenticate the requests it forwards.
2. Issue each developer a gateway credential, so usage is attributed to the developer and offboarding revokes one credential.
3. Distribute the base URL and a credential through a managed settings file and your secrets tooling. Without settings distribution in place, developers set the variables themselves.
4. Have each developer check for the configuration in Claude Code.

The last step makes distribution problems surface before developers depend on the gateway. The gateway itself must expose an API format that Claude Code supports.